A developer trimming an agent's bill might consider dropping the code that prints status notes between tool calls. That change saves nothing. If Claude Opus 5.6 writes such a note during a Messages API request, the whole note is charged as output tokens, shown or not. The notes are progress updates, whose display setting is in beta, and their billing follows their full length.